**Output handling for injected commands in Claude Code skills**

Injected commands, the `` !`<command>` `` placeholders in a Claude Code skill, have their output handled the same way as Claude's own shell commands. With the default `bash` shell, Claude Code merges stderr into stdout, so anything a command writes to stderr appears in the injected text. Size is handled separately: output that goes past the Bash tool's inline ceiling is not truncated, and arrives as a file path together with a short preview.